**Finding browser_tool_utils from the browser-use-demo's browser tool**

In Anthropic's browser-use-demo quickstart (anthropics/claude-quickstarts), the `browser_tool_utils` directory sits under `browser_use_demo/`, not inside `tools/`. Two references once pointed one level too low. The `KEY_MAP` import named `.browser_tool_utils.browser_key_map` and needed a second dot, becoming `..browser_tool_utils.browser_key_map`. The JavaScript utility files were sought at `Path(__file__).parent / "browser_tool_utils"`, and the correct expression is:

```python
Path(__file__).parent.parent / "browser_tool_utils"
```

Both bugs were corrected on 10/6/25 in `browser_use_demo/tools/browser.py`.